Tool runner (beta) approval gates differ by Claude SDK, which is why a manual loop, gated inline before the function call, is recommended for destructive tools. Taking over the runner's loop stops the function in Java (`runner.setNextParams(...)`) and Ruby (`runner.feed_messages(...)` inside `each_message`, though `max_iterations` doesn't count those turns). TypeScript and PHP `pushMessages` stops it only if you push a `tool_result` for every call. Python's `runner.append_messages` doesn't: `break` stops it, with `runner.close()` called before leaving. C#'s `PushMessages` doesn't either, so gate in `Run` and return a "user declined" result. Go has no takeover; gate in the tool's handler.